When the host stops, a beekeeping-supply shop's hive-log agent may be in the middle of editing its saved notes. The developer has no list of running jobs and so no way to wind them down.

Anthropic's sample Python webhook handler for Claude Managed Agents self-hosted workers (beta on the Claude API and Claude Platform on AWS) keeps such a list. Each task that drains the queue through `run_queued_work()` joins a set and leaves it when done:

```python
inflight: set[asyncio.Task[None]] = set()

# inside the handler
task = asyncio.create_task(run_queued_work())
inflight.add(task)
task.add_done_callback(inflight.discard)

async def shutdown() -> None:
    for task in inflight:
        task.cancel()
    await asyncio.gather(*inflight, return_exceptions=True)
```

`shutdown()` cancels whatever remains and waits for it. That gives a running work item the chance to upload changed memory files and remove its store directories before the process exits. The host's shutdown hook awaits `shutdown()`.